`modernize-preflight` is the command in the code-modernization plugin for Claude Code (published in the anthropics/claude-plugins-official repository) that is meant to be run first. It checks the environment, records where the code lives, and says what to fix before any other modernization command runs. Its argument hint is:

```
<system> [target-stack] [--source <path>]
```

The first argument names the system being modernized, and the optional second one names the stack to move to. If the target-stack value starts with `--`, the command treats it as a flag and not as a stack.